A bakery owner named Priya types, "Help me with my taxes," without knowing whether last quarter's bank transactions have been matched to her books.

In Anthropic's Small Business plugin, any tax request routes first to `/tax-prep`. That step confirms the books are closed and reconciled before it runs the tax-season-organizer skill, which prepares quarterly estimates and 1099 lists for the owner's accountant. Priya's request therefore starts at `/tax-prep`.

The tax-season-organizer skill is meant to be used directly only when the owner says the period's books are already closed. Its description gives three example phrasings: "books are closed, now do the 1099s," "run the quarterly estimate off the closed numbers," and "just the contractor W-9 list." Had Priya opened with a statement like one of those, the skill could run directly.